Cache diagnostics narrows the search to two causes when it reports no difference between consecutive Claude Messages API requests (`diagnostics: null` after a real `previous_message_id`) while `usage.cache_read_input_tokens` sits at or near zero. Either the prompt cache entry had expired before the second request, or the prompt is shorter than the minimum cacheable length. In both cases the requests match and the cache had no entry to read.